**Q: First time setting this up for my team. Where in the Claude Console sign-up do I put our tax number, and in what order do things happen?**

The tax number comes after the address when you create a Claude Console organization:

1. Enter your address information during sign-up.
2. Look for an optional tax or VAT ID field. It appears only if your address is eligible for tax purposes.
3. Type your tax or VAT ID into that field.
4. Continue. If the ID is entered correctly, you can proceed with the sign-up.

Because the option depends on location, not everyone sees the field in step 2.